The owner of a Claude-powered research-summary tool finds a long paragraph in the prompt that asks for a written checklist before each answer. Across past transcripts, after subtracting the prompt's own mentions, the checklist almost never appears. He plans to delete the paragraph and report a saving.

The saving will not arrive. This tally is called a corrected engagement count, and a value near zero shows that the instruction is being ignored. Such text is dead weight. It triggers no actions, and while it is served from the prompt cache it is nearly free, so removing it does not cut cost on the Claude API.

The condition is that caching is healthy, which he can check by seeing a nonzero `cache_read_input_tokens` in responses. His cost effort belongs on instructions that do cause redundant actions, such as duplicate lookups.